**Looking for a "don't store" flag on batch creation**

*Is there some parameter to make Claude batches stateless, so nothing lands on Anthropic's servers?*

Batches cannot work without storage. The Message Batches API is asynchronous: you hand over a set of Messages requests, each is processed independently, and you fetch the results after processing has ended for all of them. Both the inputs and the outputs have to be held server-side until the batch completes and the results are retrieved.

What you do control is how long the data stays afterward. It is stored for up to 29 days from batch creation, and you can delete a processed batch sooner with `DELETE /v1/messages/batches/{batch_id}`.